**New here. How do I translate "1M tokens" into words or characters so I can tell whether my text archive fits?**

The conversion depends on the tokenizer, which is what splits text into tokens. On the current Claude tokenizer, introduced with Claude Opus 4.7, 1M tokens is roughly 555k words or 2.5M Unicode characters. Models that came before it fit about 750k words into 1M tokens.

Suppose your archive holds 600,000 words. By these estimates it would fit within 1M tokens on a model from before Claude Opus 4.7 but would overflow 1M tokens on the current tokenizer. A 400,000-word archive fits under either estimate. All of these ratios are approximations, so leave some margin when your text is close to the limit.